**We're still on `claude-sonnet-4-6`. Is that too old for an effort-level comparison?**

It is supported. An effort comparison sends one prompt at each effort level, the setting for how many tokens Claude spends on a response. The supported Claude models, by family, are:

- Fable: `claude-fable-5-2`, `claude-fable-5-1`, `claude-fable-5`
- Mythos: `claude-mythos-5-2`, `claude-mythos-5-1`, `claude-mythos-5`, `claude-mythos-preview`
- Opus: `claude-opus-5-6`, `claude-opus-5-5`, `claude-opus-5`, `claude-opus-4-8`, `claude-opus-4-7`, `claude-opus-4-6`, `claude-opus-4-5-20251101`
- Sonnet: `claude-sonnet-5-6`, `claude-sonnet-5-5`, `claude-sonnet-5`, `claude-sonnet-4-6`
- Haiku: `claude-haiku-5-5`

Being on this list does not mean that a model has all five levels (`low`, `medium`, `high`, `xhigh`, `max`). Levels differ by model, so check whether yours supports `xhigh` and `max`, and take out any it lacks before you run the loop.